**Summarizing with a different model while keeping thinking valid**

One compaction request run on a model without preserved thinking is enough to invalidate the thinking in turns kept from before it. Preserved thinking, found on models including Claude Haiku 5.5 and Claude Mythos 5.2, is the Claude API's verification of replayed thinking against its original history. A harness that hands summarizing to another supported model should therefore pick one with preserved thinking each time. Naming a different model is an option of on-demand compaction, the `compact-2026-09-04` beta, where available; threshold compaction uses the request's own model.